**What does the virtual-agent/ios skill in the Zoom plugin cover?**

It covers integrating Zoom Virtual Agent into an iOS app through `WKWebView`, the web view in which the app loads the agent. The skill is part of the partner-built Zoom plugin for Claude, which lives in Anthropic's knowledge-work-plugins GitHub repository.

Its description names four jobs: script injection from Swift or Objective-C, message handlers, the `support_handoff` relay, and URL routing policies. The description reads in full:

```yaml
name: virtual-agent/ios
description: "Zoom Virtual Agent iOS integration via WKWebView. Use for Swift/Objective-C script injection, message handlers, support_handoff relay, and URL routing policies."
```

Product-level Virtual Agent patterns and the Contact Center mobile scope are handled by other skills that this one chains to.